**My Python MCP server imports `requests`, and I already pip-installed it. That should be enough when Claude Code launches the server with `uvx`, right? Also, where does `uvx` come from?**

You get `uvx` by installing uv, Astral's Python package manager. As for `requests`, the pip install isn't enough. `uvx` runs the server in a temporary environment, and that environment won't contain an extra package just because pip installed it on your computer. Request it explicitly by placing `--with requests` after `uvx`:

```bash
claude mcp add --scope user rooms -- \
  uvx --with requests --from "mcp[cli]==2.4.0" mcp run /path/to/server.py
```

Use `--with` the same way when your server needs a different package.